**My uplift has a delta catalog and a baseline but no `PLAYBOOK.md`. I can still fan out to all the units, right?**

No. In Anthropic's Code Modernization plugin, the `modernize-status` command reads a missing `PLAYBOOK.md` as a sign that the pilot has not happened, and without the pilot the fan-out must not happen. Uplift is one of the plugin's three build commands, alongside `transform` and `reimagine`, and its artifacts are `DELTA_CATALOG.md`, `BASELINE.md`, `PLAYBOOK.md` and `modernized/$system-uplifted/UPLIFT_NOTES.md`, where `$system` is the system's name. The uplift notes answer two questions for each unit: does it build on the target, and was the baseline reproduced? Having the first two files is not enough to proceed.